# How to write an entry that Claude Code's `telemetry` mod accepts

Built-in and official plugins record analytics through `$.telemetry.log` and `$.telemetry.mark`. The `telemetry` mod that implements them allows nothing free-form into a row, and an entry that breaks a rule is refused before anything is queued. Check these points in order.

1. **Name things in snake_case.** The event name, the feature name and any `reason` are snake_case tokens.

2. **Match `reason` to `kind`.** A mark's kind is `ok`, `sad` or `bad`. Leave `reason` off an `ok` mark, where it is refused, and supply it on the other two, where it is required.

3. **Use one of three value types.** A value is a finite number, a boolean or a Choice, which is a string named together with the list it is chosen from. This holds under `log` and `mark` alike.

4. **Stay within 20 properties** for one entry.

5. **Spell keys in an allowed form.** A property key, like a Choice's member, is a lowercase token or camelCase or PascalCase words, and it is sent as spelled. It uses letters and `_`, with at most one abbreviation of up to four letters and one number of up to two digits, the number following a lowercase letter. `costUSD` qualifies. Other text with a capital is refused, and so are `pluginId` and a repeated key, in any case.

6. **Be stricter with a Choice's key.** It is lowercase or plain camelCase, and it cannot be a respelling of a key the CLI reads by one spelling (`modelId`).

Two entries that follow these rules:

```js
$.telemetry.log({ event: 'index_built', props: { costUSD: 0.4, cached: false } })
$.telemetry.mark({ feature: 'index', kind: 'ok' })
```